**In my experience a longer, warmer-sounding email beats a short cold one, even if the warmth is a bit faked. Doesn't Anthropic's outreach-composer skill work on the same assumption?**

It takes the opposite position. The Slop Test, the draft-checking file of the outreach-composer skill in Anthropic's Small Business plugin, claims that an honest cold email at 40 words outperforms a fake-warm one at 120 words. It also gives a second reason, which concerns reputation: the honest version does not cost the business owner credibility if the prospect ever compares notes. Both points support its instruction to Claude for drafts with no real signal or connection, which is to write a shorter, openly cold message instead of inventing a reason for contact.